At a recruiting startup, Mei Ling wants incoming messages from Anthropic routed to the right colleague automatically. Her current workaround scans the text for words like "warning" and guesses.

Guessing is unnecessary. Every notice returned by List Review Notices (`GET /v1/compliance/review/notices`), in the Claude API's beta Compliance API, has a `kind` object whose `type` is one of four values:

- `response_requested`: Anthropic asks you to respond to the cases in the notice's `case_ids`.
- `warning`: Anthropic warns the organization.
- `question`: Anthropic asks the organization a question.
- `action_taken`: Anthropic took an action, such as a suspension.

```json
{
  "kind": {
    "type": "response_requested"
  }
}
```

Since `kind` is an object and not a plain string, her routing code reads `kind.type` and branches on those four values.